"I added your organization an hour ago, so try again," Leopold told a contractor, whose login to Claude Desktop failed once more. Leopold handles IT for a construction company on the Team plan. The contractor's app had been open all morning.

The open app explains it. Leopold had edited `forceLoginOrgUUID`, the policy key that requires a login to belong to a listed organization and is available to administrators on Team or Enterprise plans. Claude Desktop reads this setting when it launches. After any change to it, the user has to quit Claude Desktop and reopen it. Leopold asks the contractor to do that before logging in again. If the login still fails, Help > Troubleshooting > Generate Diagnostic Report shows the value that the app read.